Tom manages a dog grooming salon and has no downloaded file of his customer ratings, yet he wants a read on them today. Without an export, the review-reputation skill in Anthropic's Small Business plugin falls back to fetching the business's public review pages and reading what renders. The skill regards this as useful but partial, because those pages truncate, paginate and reorder. It therefore tells Claude to state that in the Sources section of the report instead of presenting the pull as complete, for example:

```
Yelp (web, partial)           6   — page shows most recent only
```

Tom has another option as well. He can paste reviews directly into the chat. The skill accepts pasted text, tags it `[Review]` like any other source, and uses it.